How seriously should a short list of automated findings be taken? Yusuf, who volunteers on an open-source mapping project, got only two items back on a long pull request. He wonders whether to believe them, and whether to worry about the weaker findings that were held back.

The Code Review Plugin in Anthropic's claude-plugins-official repository gives each issue a confidence score from 0 to 100, and by default its `/code-review` command reports only those at 80 or above. The plugin's README says issues scoring 80 or higher are usually correct. It also advises trusting the filtering, on the grounds that the threshold prevents noise.

"Usually" is the README's own word, and it separately recommends treating agent findings as a starting point for human review. Yusuf should therefore expect both items to be real and still read the code himself.